An on-call engineer gets a message from his chat bot: Claude Code wants to use `Bash`, "Run shell command". He has no idea what would run if he said yes.

His bot is a Claude Code channel, an MCP server that relays tool-approval prompts, and it prints only the request's `description` field. That field is a human-readable summary of what the tool call does, never the command itself. For a Bash call it holds Claude's description of the command. When the model gives no description, it is the constant `Run shell command` and carries no command detail. The command is in `input_preview`, so his server should render that field whenever it has room. He should treat both fields as untrusted unless he controls the client fleet.

Channels are in research preview, and Team and Enterprise organizations must explicitly enable them.